A negative reconciliation gap is written with a true minus sign "−" instead of a hyphen, a positive one with "+", and on-chain or calculated balances carry no sign. Fiat amounts appear as "$X.XXXM" from $1M, "$X.XXK" from $1K and "$X.XX" below that. Token amounts become "X.XXXB", "X.XXXM" or "X.XXXK" from 1B, 1M and 1K; under 1K they show up to 6 significant figures with trailing zeros trimmed. These conventions are those of the TRES Finance plugin's tres-recon-gaps skill.